Two colleagues at a gardening-advice app disagree over a screenshot. One of them captured the **Rate limits** page of the Claude Console for their Claude Platform on AWS organization, and the badge in the header reads **Custom tier**. She takes this as proof that someone negotiated special terms. He recalls no such negotiation, and the organization is only days old.

The badge settles nothing. On Claude Platform on AWS, it reads **Custom tier** for all organizations, no matter which usage tier they are really on. A usage tier is a fixed step that pairs rate limits with a monthly spend cap, and new organizations are placed on the Start tier. A brand-new organization on Start and an established one on a higher tier see the same label.

For capacity planning, the pair should rely on the rate limits that the page lists and disregard the badge.